The permission `vaults.update` in Google Cloud IAM opens four routes on Claude Models on Google Cloud (Anthropic managed):

```
POST /v1/vaults/{vault_id}
POST /v1/vaults/{vault_id}/credentials
POST /v1/vaults/{vault_id}/credentials/{credential_id}
DELETE /v1/vaults/{vault_id}/credentials/{credential_id}
```

The first route acts on the vault, and the other three create, change and delete a credential inside it. Because the `DELETE` route is on this list, removing a credential does not depend on `vaults.delete`. Archiving a credential falls outside the list and is authorized by `vaults.archive`.